### Any header worth adding beyond auth and version?

*My script that pulls Claude usage and cost reports is turning into a proper integration. Right now it sends only `x-api-key` and `anthropic-version`. Anything else recommended?*

Set a User-Agent header that names your app. Anthropic recommends this for integrations built on the Usage and Cost API, the legacy API behind `/v1/organizations/usage_report/messages` and `/v1/organizations/cost_report`, because it helps Anthropic understand usage patterns. The suggested form has an app name, a version, and a URL:

```text
User-Agent: YourApp/1.0.0 (https://yourapp.com)
```

Replace those placeholders with your own values and send the header next to the two you already have. Since this API is legacy, new integrations should use the Usage and Cost Analytics API, which is in beta.